Each Claude Managed Agents (beta) event should reach Python code once, even when both the history and the live stream contain it. A set of event IDs does that job. One case needs care: a history event lacking `processed_at` is only queued, so the loop skips it without recording its ID and lets the stream deliver it after processing. With the stream opened ahead of the history call, this generator implements the consolidation pattern.

```python
def merged_events(client, session_id):
    stream = client.beta.sessions.events.stream(session_id=session_id)  # first
    history = client.beta.sessions.events.list(session_id=session_id)  # second
    seen = set()
    for ev in history:
        if not ev.processed_at:
            continue  # queued; arrives on the stream later
        seen.add(ev.id)
        yield ev
    for ev in stream:
        if ev.id not in seen:
            seen.add(ev.id)
            yield ev
```